If colleagues following your link still see an older figure after you revised it in Claude Science, it is because the link holds a copy of the version you originally shared. Refreshing it takes one action on the newer version: open it and select **Share** (or **Shared**) once more. Take care with notebook files shared by link, since the code goes along with them and any keys or passwords in it should be looked for beforehand.